To save setup time, the builder of a database-migration assistant wants two Go tools preinstalled: `goimports`, and a schema checker that a trusted partner hosts at `go.example.com`.

Only the first suits the `packages` field of a Claude Managed Agents (beta) cloud environment with `limited` networking. Modules in `packages` are installed before the agent can set `GOPRIVATE` or `GONOSUMDB`, the settings that skip verification against `sum.golang.org` for hosts outside Anthropic's list of well-known public module hosts. In Python:

```python
environment = client.beta.environments.create(
    name="migration-assistant",
    config={
        "type": "cloud",
        "packages": {"go": ["golang.org/x/tools/cmd/goimports@latest"]},
        "networking": {
            "type": "limited",
            "allowed_hosts": ["go.example.com"],
            "allow_package_managers": True,
        },
    },
)
```

The partner's checker is installed during each session instead, after the agent runs `go env -w GOPRIVATE=go.example.com`. That setting is for trusted hosts only.